**In VS Code, hitting Escape or Stop in Claude Code kills everything, background agents included, right?**

No, not as of Claude Code 2.1.286. In VS Code, that release changed Stop and Escape to end only the current turn. Background agents keep running, and you can stop them one by one from the agent map. To halt a background agent, go to the agent map and stop it there. Another VS Code change arrived in the same version: the "✻ Claude Code" status bar item now shows in every window, so you can open Claude when no file is open.